**Where the message and result types live for a browser loop**

*Which types describe the history list and the results list? I'm using `client.beta.messages.create` with a browser driver, in both Python and TypeScript projects.*

Use the SDK's beta types, as the browser toolset is in beta. In Anthropic's Python SDK, two imports from `anthropic.types.beta` cover a loop without the tool runner:

```python
from anthropic.types.beta import BetaMessageParam, BetaToolResultBlockParam

messages: list[BetaMessageParam] = [{"role": "user", "content": "Open example.com"}]
results: list[BetaToolResultBlockParam] = []
```

The TypeScript SDK exposes them under `Anthropic.Beta`, and the loop uses a third type. `Anthropic.Beta.BetaMessageParam` types the history, `Anthropic.Beta.BetaToolResultBlockParam` types the results, and `Anthropic.Beta.BetaToolUseBlock` appears in the type guard that picks out the driver's calls:

```typescript
const results: Anthropic.Beta.BetaToolResultBlockParam[] = [];
const calls = response.content.filter(
  (block): block is Anthropic.Beta.BetaToolUseBlock =>
    block.type === "tool_use" && block.toolset_name === browser.toolsetName
);
```